**Removing a cluster or host to free a CA slot**

Removing a cluster or host is the way to make room under **Certificates** on a Claude Enterprise MCP tunnel when each unrevoked certificate authority (CA) is in use. In that situation no CA is revoked. The cluster or host chosen must have a CA that no other install shares. When none meets that condition, or the tunnel has a single install, contact your Anthropic account team. On a research preview tunnel, these directions hold for release 3.0.0 or later.